Reordering blocks is the remedy for `` `tool_result` blocks must come before other content `` when the offending text or image shares a `user` message with the late result. In Claude Messages API async tools, a late result is a `tool_result` that arrives after the same call's running result (`status: "running"`). Move the message's `tool_result` blocks ahead of the other content. A message ordered as text, late result, image becomes late result, text, image. Nothing has to be deleted from the message to clear this 400 error.